**S3 bucket and KMS key for EFS on Amazon Bedrock: who creates them and where**

The S3 bucket and KMS key provide the customer-controlled storage that Enterprise Frontier Safeguards (EFS) uses for retained prompts and responses. A platform, meaning a company that serves Claude to its own end customers through Amazon Bedrock, decides for each eligible end customer whether it or the customer holds them. The holder creates both by following AWS's bucket and key instructions. Both belong in the AWS Region where the platform will create that end customer's Bedrock project.